**Q: Anthropic's Claude in Chrome results talk about attacks that "reached the model." I take that to mean some attacks are never even seen by Claude. Correct?**

Correct. In Anthropic's browser prompt injection evaluation, an attack reaches the model when the model sees it, and not all attacks do. In some cases, the actions Claude takes mean it never encounters the malicious instructions. The number that get through can vary with a model's behavior. In the results Anthropic published on August 26, 2026, the behavior of Claude Opus 4.5 resulted in a lower number of attacks reaching it, but Opus 4.5 still had the highest percentage of successful attacks.